**A chat in a project that adds cost outside it**

A chat's own messages count toward its project in the Usage and Cost Analytics API, yet the same chat can also add cost to a row that has no project ID. One explanation is Research in claude.ai: a portion of the cost of every Research run is reported without a project. This is expected in reports by project and project tag, a beta feature.